**Release names versus image versions in the MCP tunnel stack**

A release name in the Claude Enterprise MCP tunnel stack is the version of its Helm chart. The images inside a release carry versions of their own, which need not equal that number. Release 3.0.0, dated December 15, 2026, showed this: the chart `tunnel` was `3.0.0`, but the proxy image `tunnel-gateway` was `v1.0.0` and the tunnel client image `tunnel-client` was `v0.4.9`.